**Choosing a fix after an intended call is blocked**

If Claude Code's server-side auto mode classifier blocks something you wanted, citing a policy such as `[Sensitive Information Leakage]`, the fix is to give it more context, and the right form depends on how far the permission should reach. For one occurrence, tell Claude to do it and name the action and target. For a trusted place such as a package registry, add it to `autoMode.environment`. For recurring work, describe it in `autoMode.allow`.